When a Titan user wants Claude to look something up, the readable material consists of email, calendar availability, tasks and contacts. For email, reading covers running a search, opening individual messages or threads, and browsing through folders and labels. Subject to the user's Titan plan, which varies by provider, Claude gets this read access from Titan MCP, the integration listed in the Claude marketplace as Titan Email.